Mixed units ($bn against $m), a miscounted number of years n, base-year figures that differ from source documents, or growth rates that depart from the stated methodology are caught by input verification. Formula verification looks for other faults: a projection not using `PV × (1 + r)^n`, a multiple reversed from enterprise value ÷ metric, a wrong base year in a growth-rate denominator, or shares that fail to sum to about 100% where they should. Output and consensus verification complete the four-part checklist, applied before using calculated values, in the Pitch Agent pitch-deck skill's `calculation-standards.md` in anthropics/financial-services.